**Are Inference hooks fire-and-forget notifications? Also, can my handler count on getting prompt, tool call, and file events every time?**

Neither assumption holds. With Inference hooks (Claude Enterprise only), each request to your AI security server is called a frame, and for every frame Anthropic waits until your server responds or the verdict timeout elapses. Your response time is therefore time spent waiting.

An organization can also receive some kinds of frame and not others, so don't write logic that depends on seeing all of `"prompt"`, `"tool_call"`, and `"file"`. Read the top-level `type` field of each frame, and handle a value you don't recognize gracefully.